Nobody verified or attached anything today, yet AWS CloudTrail has four new access-denied errors on the key that an organization uses as its customer-managed encryption key (CMEK) with Claude. A colleague may have viewed the key on claude.ai. For Claude Platform and Claude Enterprise, a view has the same effect as verifying the key or attaching it to a workspace, and four expected denials result each time. The source of those entries is Anthropic's check of the key.